**How to upgrade the Anthropic Terraform provider from 0.1.0 to 0.2.0**

Version 0.2.0 (2026-12-15) of the public beta provider writes former string settings as objects.

1. **Copy the state file if you may need it.** Once the first `apply` or `apply -refresh-only` has run with 0.2.0, there is no way back to 0.1.0.

2. **Rewrite the string settings.** The old value, in lower case, becomes the name inside the braces. Until this edit is done, `validate` and `plan` report "object required, but have string".

```hcl
# 0.1.0
effort            = "high"
permission_policy = "always_ask"

# 0.2.0
effort            = { high = {} }
permission_policy = { always_ask = {} }
```

3. **Edit the expressions and outputs that read these values.** Replace `model.effort == "high"` with `model.effort.high != null`. An output that passes one of the values on changes type, and configurations that read it through `terraform_remote_state` will see that.

4. **Read the first plan before applying it.** A string comparison that you missed draws no error from `validate` or `plan`. `model.effort == "high"` is now always `false` and `model.effort != "low"` always `true`, so a resource with `count = model.effort == "high" ? 1 : 0` is planned for destruction.

5. **Run the first apply without `-refresh=false`.** State from 0.1.0 lacks the attributes that 0.2.0 adds, and with the flag the apply can end with "Provider produced inconsistent result after apply". If that happens, the change still goes through and the next plan is clean.

The state itself needs no action, because the provider upgrades it. Before that first apply, `terraform state show` shows nothing for a 0.1.0 resource and `terraform show` fails.